**Constraints on `x-mcp-header` values for event types**

`x-mcp-header`, the annotation that marks an `inputSchema` property for mirroring into an HTTP header, has no separate value rules for events. The MCP Events extension proposal (SEP-3415, created 2026-10-05) applies the constraints of the Streamable HTTP transport. When an event type's annotations violate those constraints, the client MUST exclude that event type from the result of `events/list`, the method that lists a server's event types. The client SHOULD also log a warning.